**What GitHub authentication proves in the MCP Registry**

Felix is adding a forecast tool to a farming app. He finds a Model Context Protocol (MCP) server named `io.github.my-username/weather`, and its endpoint sits on the domain of a weather company he recognizes. He wonders whether that company published it.

The name cannot tell him. In the MCP Registry, currently in preview, a server published with GitHub authentication under `io.github.my-username/weather` proves control of the `my-username` GitHub account. It proves nothing about control of the domain that serves the remote URL, which is the address listed under `remotes` in `server.json`.

This follows the Registry's general rule: it verifies the namespace in the server `name` and never the remote URL, whichever authentication method is used. Felix records the publisher as the holder of that GitHub account and does not credit the listing to the weather company.